The mailing list at Gideon's bookshop is full of addresses typed with mixed capitals. As he writes a sign-up tool for a Python MCP (Model Context Protocol) server, he wants a custom check that refuses blank addresses and stores the rest in lowercase.

That job belongs to a Pydantic v2 validator, a method that checks a field of the input model. According to the Python MCP Server Implementation Guide in Anthropic's mcp-builder skill, validators require the `@classmethod` decorator, and type hints are required for validator methods. Its `CreateUserInput` example does what Gideon needs:

```python
@field_validator('email')
@classmethod
def validate_email(cls, v: str) -> str:
    if not v.strip():
        raise ValueError("Email cannot be empty")
    return v.lower()
```

`@field_validator('email')` is stacked above `@classmethod`. The hints are `v: str` and `-> str`. An empty value raises `ValueError`, and any other value comes back as `v.lower()`.